Two services make up a screenwriting assistant on the Claude API. One sends short, one-off requests for character names. The other carries week-long script discussions and has the API condense earlier turns when they grow too long. A teammate asks which calls the summarizing feature's data terms describe.

The answer is the second service's calls. That automatic condensing is threshold compaction (beta), enabled with a `compact_20260112` edit in `context_management.edits`. The endpoint to which its data handling terms apply is `/v1/messages` called with `context_management`.

For that endpoint and parameter together, the terms are:

- Zero data retention: eligible, though restrictions apply to Covered Models.
- HIPAA: not eligible.

To find the covered traffic in the codebase, the team can search for Messages API requests that set `context_management`.